Oral-history volunteers upload interview transcripts of wildly different lengths, and the archive's summarizer estimates their size by counting words. A developer would prefer an exact measurement from Claude before each request. The project uses Claude Fable 5.2 on Amazon Bedrock.

Token counting is the Claude Platform feature for measuring input size. It is GA on the first-party Claude API and on Bedrock in general, but that Bedrock status doesn't settle the question for Claude Fable 5.2 or Claude Mythos 5.2, which Bedrock serves on `bedrock-runtime` only. For these two models on Bedrock, token counting is unconfirmed.

Unconfirmed means not verified either way at the time of writing. It has not been shown to work, and it has not been shown to be unsupported. The developer should keep the word-count estimate available until she has established whether token counting works in her deployment.